Before recommending an acquisition, a private equity principal reviews a staffing breakdown of the target company. He worries about the records that end up in no category at all, because a large leftover pile could distort the picture he is betting money on.

The measure he is asking about is the unclassified data rate, meaning the share of data that a system leaves without a category. Anthropic's case study on Aura Intelligence reports that Aura lowered its unclassified data rates to under 8% across industries with Claude in Amazon Bedrock. The case study ties this to Claude's classification accuracy and calls the rate a crucial metric for customers who make significant financial decisions based on Aura's insights.